Sofia maintains an automated job that produces product videos for a furniture retailer, and she is tired of runs that stop halfway because one step failed for a moment.

The QuickDesign skill's voice-continuity reference names this risk in one common way of keeping a voice consistent. A chain of voice clone → text-to-speech (TTS) → silent video generation → lipsync makes each step a separate API call, and the reference argues that one transient failure stalls the whole pipeline. By contrast, `audio_urls` on Seedance 2.0 R2V (reference-to-video) is one parameter on one API call. In the QuickDesign CLI it is the `--reference-audio` flag of `quickdesign video generate`. Sofia can extract segment 1's audio once and pass it to each later segment, which removes the clone, TTS and lipsync calls from her job.